**Making a connect token for an MCP tunnel**

The **Create connect token** button, on a tunnel's page in claude.ai, asks the Owner for a name and for a lifetime under **Expires in**. It produces the token that tunnel clients of a Claude Enterprise MCP tunnel connect with. Take care with it, because any tunnel client that connects using the token can receive any request for the tunnel. Copy the value right away, since it appears once, and write down its expiry date.